**Rejecting a bad request before the agent runs**

An expense agent should turn away "Need approval for the thing" because it contains no dollar amount. With the Claude Agent SDK for Python, the application can test the message itself and return a rejection without starting the agent loop, then apply a second test to the final result once the loop finishes. Handling it this way leaves the application, not a framework, in charge of what a rejection does. These pre- and post-checks replace the OpenAI Agents SDK's `@input_guardrail` and `@output_guardrail`. To attach the input check to the agent's options instead, use the `UserPromptSubmit` hook.